The analyzing-financial-statements skill, a custom financial ratio skill for Claude in Anthropic's claude-cookbooks repository, states four limitations in its SKILL.md. It requires accurate financial data. The industry benchmarks it compares against are general guidelines. Some of its ratios may not apply to all industries. Historical data doesn't guarantee future performance.